**Q: We spent weeks tuning `effort` on Claude Opus 4.8. I assume we copy that value to Claude Fable 5.2 and move on?**

Retest instead of copying. Run a new effort sweep, meaning your own evals repeated across effort levels, against `claude-fable-5-2`, and choose from those results rather than from a setting tuned for Claude Opus 4.8. Claude Fable 5.2 supports all five levels and defaults to `high`.

The sweep is one piece of the move. The base procedure is the migration checklist for Claude Opus 5, applied with `claude-opus-4-8` as the model ID you replace. It fits because both Opus models accept `thinking: {type: "disabled"}`, forced tool choice and the `computer_20251124` tool, among other shared traits. Where guidance specific to Claude Opus 4.8 differs from the Claude Opus 5 steps, the Opus 4.8 guidance wins.